# Posting as a user and replying as a bot: two Zoom Team Chat operations compared

Zoom Team Chat has two integration types that are not interchangeable, according to the `build-zoom-team-chat-app` skill in the partner-built Zoom plugin (Anthropic's knowledge-work-plugins repository). The Team Chat API sends messages as a real authenticated user, and the Chatbot API sends them as a bot. The skill shows a common operation for each.

| | Send to a channel | Handle a button click |
|---|---|---|
| API | Team Chat API | Chatbot API |
| Started by | Your code | An `interactive_message_actions` webhook |
| Destination | `to_channel`, the channel ID | `toJid` and `accountId` from the payload |
| Text field | `message` | `text` inside a `body` item |

The user-type call is a POST with a bearer token and a JSON body:

```javascript
await fetch('https://api.zoom.us/v2/chat/users/me/messages', {
  method: 'POST',
  headers: { 'Authorization': `Bearer ${token}` },
  body: JSON.stringify({
    message: 'Hello!',
    to_channel: 'CHANNEL_ID'
  })
});
```

The bot-type code is a case in the webhook handler. It inspects `actionItem.value` and answers with `sendChatbotMessage`:

```javascript
case 'interactive_message_actions': {
  const { actionItem, toJid, accountId } = payload;
  
  if (actionItem.value === 'approve') {
    await sendChatbotMessage(toJid, accountId, {
      body: [{ type: 'message', text: '✅ Approved!' }]
    });
  }
}
```

The skill's security practices for Team Chat integrations cover the values that pass through such code. Messages should be limited to 4096 characters and stripped of control characters. JIDs, the identifiers carried in fields such as `toJid`, should be checked against the format `user@domain` or `channel@domain`. Credentials belong in environment variables and are never hardcoded.